**I've thrown the same race-condition bug at Claude Code twice and the fixes didn't hold. Can I make it think harder?**

Yes. Type `/effort max` first, then describe the bug:

```
/effort max
```

That command pushes Claude Code's reasoning depth to the top of the effort scale. Claude takes longer to respond and explores more branches of the problem, so the answer you get back is more likely to hold up under scrutiny. The order matters: set the effort level before you lay out the problem.

Because it is slower, `/effort max` is best saved for the hard cases, where a wrong answer would cost you an afternoon. A bug that has already beaten you twice is a good candidate. Expect a wait, and step away while it works.